**My old notes say to use `/ultraplan` to get a plan that I can review in the browser. What happened to it?**

Your notes are out of date: `/ultraplan <prompt>` has been removed from Claude Code. It used to send a planning task to a cloud session, where you reviewed the result in your browser.

The replacement is plan mode. Before a large change, run `/plan` to have Claude write a plan. Update any team notes or habits that still mention `/ultraplan` so that they point to plan mode, since the older command no longer does that job.